Logging which limit an advisor model ran into takes two separate checks with the Claude API's beta advisor tool (`advisor_20260301`). A result block showing `stop_reason: "max_tokens"` means the advisor's output for that call reached the tool's `max_tokens` cap. A block whose `content` has type `advisor_tool_result_error` and `error_code` `max_uses_exceeded` means the request exceeded its consultation cap, `max_uses`. Both signals appear on the `advisor_tool_result` block, the first in `stop_reason` and the second in `content`.